**Walkthrough: from API request to printed report in Claude batch moderation (Python)**

Batch moderation sends many user comments to Claude in one prompt. This walkthrough follows Anthropic's Python example from the moment the prompt string, `assessment_prompt`, is ready. The variable `client` is a Claude API client.

**Step 1: send the request.**

```python
response = client.messages.create(
    model="claude-haiku-4-5-20251001",
    max_tokens=2048,
    messages=[{"role": "user", "content": assessment_prompt}],
)
```

The Haiku model keeps costs lower. The value 2048 is an increased token limit, set so the reply can handle a batch.

**Step 2: turn the reply into data.**

```python
text_block = next(block for block in response.content if block.type == "text")
assessment = json.loads(text_block.text)
```

The generator picks the earliest content block whose type is `"text"`, and its `.text` is parsed with no cleanup. The prompt prepares for that by requesting ONLY a JSON object, free of markdown formatting and code fences.

**Step 3: know what each entry holds.** The prompt asks for a `"violations"` array whose items have three fields:

```text
{
  "id": <message id>,
  "categories": [list of violated categories],
  "explanation": <Explanation of why there's a violation>
}
```

**Step 4: print the findings.** The caller stores the returned assessment as `response_obj`, and `user_comments` is the list of comments that was submitted.

```python
for violation in response_obj["violations"]:
    print(f"""Comment: {user_comments[violation["id"]]}
Violated Categories: {", ".join(violation["categories"])}
Explanation: {violation["explanation"]}
""")
```

Every detected violation yields three labeled items: the comment as the user wrote it, its categories separated by a comma and a space, and Claude's explanation.